**A teammate tagged Claude in our Slack channel yesterday. Can the rest of us see how it got to its answer?**

Usually, yes. Claude Tag, the version of Claude that works in your team's Slack channels, does its work in the open. Its plan, its progress and the final result all appear in the thread, and anyone in that channel can read them.

One case is different. If the task ran on your teammate's personal connectors (their own connections to tools, as opposed to Claude Tag's service accounts), the thread contains the result Claude posted, while the detailed work sits in a session that only that teammate can open. In that situation, they're the person to ask about the steps.